**Test plan for an `oauth_exchange` callback**

The component under test is the HTTP callback that a self-hosted Claude Managed Agents server calls when its model gateway takes short-lived tokens. Each case starts from this `POST` body, in which `principal` is the caller that created the session:

```json
{
  "version": 1,
  "purpose": "inference",
  "session": {
    "id": "sesn_011CZkZAtmR3yMPDzynEDxu7",
    "agent_id": "agent_011CYm1BLqPXpQRk5khsSXrs",
    "environment_id": "env_01595EKxaaTTGwwY3kyXdtbs"
  },
  "principal": {
    "issuer": "https://login.example.com/oauth2/default",
    "subject": "00u1a2b3c4d5e6f7g8h9"
  },
  "request_id": "req_011CSHoEeqs5C35K2UUqR7Fy"
}
```

| Case | Input | Pass condition |
| --- | --- | --- |
| Single sign-on caller | `issuer` is the caller's `issuer_url`, and `subject` is the caller's subject | Status `200` with `assertion` and `reuse` |
| Server API key | `principal` is `{"issuer": "cma", "subject": "server"}` | The callback recognizes this principal |
| Extra field | An unrecognized key is added | The key is ignored |
| User token | The token names one user | `reuse` is `session`, so only the requesting session can use it |
| Organization token | The token names the organization and no person | `reuse` may be `deployment`, which shares it across sessions |

`session` is also the default value of `reuse`. A token that names a person must never pass with `deployment`.

What `assertion` should contain depends on the settings. With an `exchange` block, it's a signed statement, usually a JWT, that the server exchanges at your OAuth token endpoint. If `exchange` was left out because its fields couldn't satisfy that endpoint, the callback gets the access token itself, and the server forwards the `assertion` value to the gateway.

Finish with a failure case against a running server. Make the callback fail and run a turn. Expect a `session.error` of type `model_request_failed_error`, a server log line containing `credential supplier failed`, and a session that stays usable. A failing token endpoint produces the same result.